Asked to buy what the web team needs for live shared browsing with customers, a procurement analyst named Lerato searches for a standalone Zoom product to order and finds herself unsure what to request.

There is no separate product to look for. The zoom-cobrowse-sdk skill in the partner-built Zoom plugin (anthropics/knowledge-work-plugins) notes that the Zoom Cobrowse SDK is a feature of the Zoom Video SDK. It lists three account requirements:

1. A Zoom Workplace account with SDK Universal Credit.
2. A Video SDK App created in Zoom Marketplace.
3. Cobrowse SDK credentials, taken from that app's Cobrowse tab.

Lerato's part is to confirm that the company has a Zoom Workplace account with SDK Universal Credit. The developers then create or open a Video SDK App in Zoom Marketplace and copy the credentials from its Cobrowse tab.